**A fetch fails for a domain you already allowed**

An allow rule doesn't guarantee that Claude Code's WebFetch tool, which reads web pages for Claude, will succeed on that domain. Besides having permission, the URL has to clear a second hurdle, the WebFetch domain safety check, and failing it stops the fetch even for an approved site. If you want Claude Code to skip that check, the setting that turns it off is `skipWebFetchPreflight`.